**My agent uses the advisor tool, and one of our services names a Sonnet model as its backup. Do these need attention when we switch to Claude Opus 5.6?**

Yes, and the step depends on where each service starts. Coming from Claude Opus 4.8, Claude Opus 4.7, Claude Opus 4.6, or Claude Sonnet 5, give the advisor tool a supported advisor model, and expect the advice to be encrypted.

Coming from Claude Sonnet 5.5 or Claude Sonnet 5.6, find every Sonnet model that you name as an advisor or as a fallback and replace it. A fallback is the model that retries a refused request. Claude Opus 5.6 permits `claude-opus-5-5`, `claude-opus-5`, and `claude-opus-4-8` in that role.